How are tokens counted in a trace of Claude requests, and what does such a trace look like? Both answers sit on one page, along with a description of content modes and limits and a coverage comparison between the two ways of tracing on Claude Platform. Those two ways are tracing through the SDK and tracing through the API. The page that gathers all of this is the OpenTelemetry overview: `https://platform.claude.com/docs/en/manage-claude/opentelemetry.md`.